**Q: I'm new to Claude Code and tend to leave one session running all day across several jobs. Are there commands that help keep a long session from getting expensive?**

Yes, and Anthropic's on-demand webinar "Maximizing Value from Claude Code" names three of them:

```
/clear
/compact
/rewind
```

The webinar presents these commands as the way to cut the cost of long sessions, and it teaches when to use each one. The stated goal is that you are "never paying to re-send a finished task." For an all-day session like yours, the cost to watch for is work that is already complete but is still being sent again while you move on to the next job.